Aiko looks after Slack for an Enterprise-plan game studio. She shut Claude off for the contractors' workspace, and it went quiet everywhere there except #bug-triage, where it still answers.

Claude Tag, which runs `@Claude` in Slack, has separate switches for workspaces and channels. Turning off **Enable Claude Tag in this workspace** turns Claude off in that workspace's channels, except a channel whose own enable switch is on. In Aiko's case, #bug-triage has its own switch on. Turning off **Enable Claude Tag in this channel** turns Claude off in that channel.

Both switches are at the top of the **General** tab, one on the workspace's page and one on the channel's page. Aiko opens the #bug-triage page from the **Channels** tab under **Claude's access** at `claude.ai/admin-settings/claude-tag` and turns the channel's switch off.